A new analytics team has its own workspace in Sunita's Claude Platform organization. She needs to attach that workspace to an existing federation rule, and first she wants to see which workspaces the rule already has. Her notes from last quarter are incomplete.

Both steps are available in the Anthropic Python SDK under `client.organization.federation.rules.workspaces`. The `list(federation_rule_id, **params)` method sends GET /v1/organizations/federation_rules/{federation_rule_id}/workspaces and returns the rule's workspaces as `SyncPageCursor[FederationRuleWorkspace]`. The `add(federation_rule_id, **params)` method sends POST to the same path, adds a workspace and returns a `FederationRuleWorkspace`.

```python
# client is the SDK client; the params dicts hold request parameters
rule_workspaces = client.organization.federation.rules.workspaces
current = rule_workspaces.list(federation_rule_id, **list_params)
added = rule_workspaces.add(federation_rule_id, **add_params)
```

In both methods the rule's ID is the first argument. Sunita reads `current`, confirms the analytics workspace is missing, and then runs `add`.